An infrastructure engineer named Aisha supports a team that uses Claude Code through Bedrock in auto mode, and she needed to know which classifier auto mode relied on after an upgrade. Claude Code 2.1.273 (September 15, 2026) changed auto mode on Bedrock, Vertex and Foundry to use the local classifier by default. The release described this default as holding "for now," so it was not presented as permanent. Teams that wanted the platform's server-side classifier instead could switch to it with an environment variable:

```bash
export CLAUDE_CODE_AUTO_MODE_SERVER=1
```

Aisha therefore had two options on 2.1.273: leave the variable unset for the local classifier, or set it to `1` for the server-side one.